**Q: Which block placement should I pick if I want `prefix_diff.py` to be useful on compacted traffic?**

Give the `compaction` block an `assistant` message of its own. For on-demand compaction (beta `compact-2026-09-04`), the Claude API also accepts the block as the first content block of the first kept message, but `prefix_diff.py`, the script that compares captured requests, checks the kept turns only in the standalone form:

```python
{"role": "assistant", "content": [block]}  # Python; block is the compaction block
```

Since the summarized messages are gone from the later request, the script lines the two requests up on a kept thinking block that both carry, then compares the kept turns against the earlier request.